An event planner named Diego has a Claude workflow that starts when it should, but he has not confirmed that what it creates is right. He wants a repeatable way to check the results.

In Anthropic's Complete Guide to Building Skills for Claude, this is a functional test, which verifies that a skill produces correct outputs. It checks four things: valid outputs are generated, API calls succeed, error handling works, and edge cases are covered. The guide writes its sample in a Given/When/Then format:

```
Test: Create project with 5 tasks
Given: Project name "Q4 Planning", 5 task descriptions
When: Skill executes workflow
Then:
  - Project created in ProjectHub
  - 5 tasks created with correct properties
  - All tasks linked to project
  - No API errors
```

Diego copies the shape, stating his inputs under Given and each expected result under Then.